Drivers returning a rental van submit a comment, pictures of any dents, and occasionally the rental agreement as a document. The fleet company's OpenAI SDK code bundles all of it into one `user` message and asks for high image detail.

When that code targets Claude through Anthropic's OpenAI SDK compatibility layer, each piece fares differently. The `content` can be a plain string or an array holding `text` and `image_url` parts, so comments and photos go through. For images, `url` is fully supported while `detail` is ignored, and the message's `name` is ignored too. The agreement is the problem: a part of type `file` returns a 400 error, and so does `input_audio`. The document has to be left out of these requests. PDF processing is part of the native Claude API's feature set.